Keeping a conversation going with peer agents and with long-running subagents is part of the job in a multi-agent setup, alongside sending out subagents in parallel and sustaining them. Claude Fable 5 handles the communication reliably, and it carries out the dispatching and sustaining of parallel subagents significantly more dependably than Claude Opus 4.8 does. These gains are grouped under delegation and collaboration.